**Q: Two of our teams run Claude Fable 5.1 on Bedrock. Both edit past messages, but only the newer account gets a 400. Is that a bug?**

It fits the expected behavior. On Claude Fable 5.1 (`claude-fable-5-1`), editing earlier turns invalidates thinking blocks, known as "preserved thinking", and edited history might or might not get a 400. On Amazon Bedrock and Vertex, the 400 applies to accounts and projects that first used Claude there on or after August 31, 2026. Earlier ones might or might not see it, so your older account has no guarantee. Enforcement scope is also decided per model.

Opt-in controls for preserved thinking exist as a beta on the Claude API, Claude Platform on AWS, Bedrock and Vertex. Foundry support for that beta is unconfirmed.